Story, task and bug are three of the issue types in the Canopy build plan, from Anthropic's archived riv2025-long-horizon-coding-agent-demo repository. A story is a user-facing feature or requirement, phrased "As a user, I want X so that Y", and is estimated in story points. A task is a technical work item, estimated in story points or time. A bug is a defect to fix, often urgent or high priority, and is colored red/terracotta for visibility. Each of the three can have sub-tasks and links to a parent epic.